**Q: If the model behind a coding agent is really strong, why would anything else need to look at its commands before they execute? And what would that look like?**

External checks can catch cases where the model is tricked or is using bad judgment, according to Anthropic's enterprise guide to securing coding agents, dated November 23, 2026. One of its six evaluation questions is "Are actions automatically inspected outside the model before they run?" A good vendor answer includes static analysis of commands, a separate evaluator model, and prompt injection probes. The weak answer the guide cites is "The model is very capable," which names no check outside the model at all.